**Copying a cofounder's sign-offs before deleting her account**

A cofounder is leaving a company that makes a fermentation tracker for small breweries. The remaining developer plans to copy out her security sign-offs by hand, fearing they will vanish with her account.

They are Security posture attestations, made on the Security posture page in claude.ai to record the organization's standing on each security control. When the account of the person who attested is deleted, Anthropic keeps the attestation's fields, such as the control, value and dates, without that person's account. The comment, which is the written answer saved with the attestation, is kept too.

So the statuses and explanations need no copying; only the account drops out of the fields. The Activity Feed can hold a separate record of who attested, and deleting the account does not delete that record.